# One rule and three special shapes: skills, vaults, deployments

A resource file for `ant apply`, the `ant` CLI command (1.30.0 or later) that syncs Claude API resources with a repository, follows a simple rule: take the request body that the kind's create endpoint expects and save it as YAML, JSON or Markdown. Three kinds deserve a closer look.

## Skills are directories

The format choice does not apply to a skill. It is a directory whose root contains `SKILL.md`, usually placed under `skills/`, and the entire directory travels as one bundle. The file opens with frontmatter, and the skill's Markdown instructions come after it:

```markdown
---
name: pr-summary
description: Summarize a pull request's changes and risks in the team's review format.
---
```

An agent file in `agents/` picks this skill up by putting `../skills/pr-summary` in its `skills` list.

## Vaults are tiny

A vault is a YAML file in `vaults/` with `display_name` and an optional `metadata`, and no other fields. It requires CLI 1.34.0 or later, a higher bar than the command's own minimum.

## Deployments point at other files

A Markdown file in `deployments/` joins an agent, an environment and a memory store, each named by relative path:

```markdown
---
name: Nightly review
agent: ../agents/reviewer.md
environment_id: ../environments/cloud.yaml
resources:
  - path: ../memory_stores/review-notes.yaml
    access: read_write
schedule:
  type: cron
  expression: "0 3 * * *"
  timezone: America/Los_Angeles
---

Review any open pull requests. Start with the oldest.
```

The `cron` schedule pairs an `expression` with a `timezone`. The closing prose is the message that begins every session.